The Claude Code Analytics API provides daily aggregated metrics and nothing finer. It cannot return real-time metrics, and each request covers the single day named in its `starting_at` parameter. An organization that needs real-time monitoring of Claude Code, or custom metrics and alerting, should consider Claude Code's OpenTelemetry integration instead. The Analytics API, which is part of Anthropic's Admin API, fits work done on daily totals, such as dashboards and management reports.